**Trying a new Voyage AI key from the terminal**

A single `curl` command is enough to turn text into `voyage-4` vectors from a terminal. The MongoDB Atlas model API key travels as a bearer token in the `Authorization` header, the content type is declared as JSON, and the body lists the strings to embed.

```bash
curl https://ai.mongodb.com/v1/embeddings \
  -H "Content-Type: application/json" \
  -H "Authorization: Bearer $VOYAGE_API_KEY" \
  -d '{
    "input": ["Shipping takes three days.", "Returns are free."],
    "model": "voyage-4",
    "input_type": "document"
  }'
```

Geography-scoped keys are the exception to this host and call their own geography's endpoint. The service that answers is the Atlas Embedding and Reranking API.